**Finding valid fallback targets for a Claude model**

Before naming models in the `fallbacks` parameter, which tells the Claude API where to retry a refused request, check which targets the requested model permits. The same check helps after a 400 error stating that an entry `is not a valid fallback target`. Call `GET /v1/models/{model}` for the requested model and include the server-side fallback beta, `server-side-fallback-2026-07-01`. The permitted models appear in the result under `allowed_fallback_models`.